Priya runs IT for a logistics firm and has pushed Claude Code policy to every Windows laptop through the registry. One developer works in a Linux environment on his laptop, and none of her restrictions seem to touch his sessions.

On Windows, Claude Code Desktop can run Code sessions inside a WSL 2 distribution. The Claude Code process lives in that distribution, so it finds managed settings (the organization policy that outranks developer configuration) by the WSL route, which by default reads only `/etc/claude-code`. Windows-only sources don't reach it.

Priya fixes this by deploying one key through the HKLM registry or the `C:\Program Files\ClaudeCode` file, both of which are admin-only sources:

```json
{
  "wslInheritsWindowsSettings": true
}
```

WSL sessions then inherit the same policy as host sessions. On devices that Claude Desktop detects as organization-managed, WSL sessions are off by default and have to be enabled first.